**Will ordinary Go dependencies from GitHub or `k8s.io` resolve in a restricted Managed Agents sandbox? And can I extend that support to my own domain through the allowlist?**

Most will resolve. In a Claude Managed Agents (beta) cloud environment with `limited` networking, the Go module proxy `proxy.golang.org` and the checksum service `sum.golang.org` fully serve most modules whose host is a well-known public one, such as `github.com`, `golang.org`, or `k8s.io`. Setting `allow_package_managers` to `true` makes both services reachable.

You can't extend it that way. Anthropic maintains the list of module hosts, and `allowed_hosts` has no effect on it. A module from another host, such as `go.example.com`, needs that host in `allowed_hosts` plus `go env -w GOPRIVATE=go.example.com` in each session, unless the proxy has already cached the version.